**`ANTHROPIC_API_KEY` during customer-owned storage work**

`ANTHROPIC_API_KEY` supplies an API key to the Anthropic SDKs, and it wins whenever `ANTHROPIC_AUTH_TOKEN` is set as well: the SDK sends the key and leaves out the token. That matters for customer-owned storage in Enterprise Frontier Safeguards (EFS, in beta), where each Admin API request must use an `org:admin` access token. Remove the variable from the environment before running such requests.

```bash
unset ANTHROPIC_API_KEY
```